**We launched a second brand on `example.org` and already proved that domain. I figured proof means we can add its callback to our live Claude sign-in app without approval. Our homepage and existing redirects are all on `example.com`.**

Proof is required, but it doesn't spare you the review. On a live Sign in with Claude OAuth app (in beta), a non-local redirect URI starts a review when it isn't under the same proven domain as the homepage or a registered redirect URI. Both the new URI and the homepage must be on a proven domain, meaning one verified by DNS TXT record.

During the review, people can usually still sign in, but they see your homepage's hostname instead of the app's name and logo. Organizations with invoiced billing need no review for changes.